**Payment link tools in the Cashfree connector**

The Cashfree connector for Claude, listed on the Claude marketplace, includes four tools that concern payment links:

```
create_payment_link
cancel_payment_link
fetch_payment_link_details
get_orders_for_a_payment_link
```

As their names indicate, they cover creating a link, cancelling one, fetching its details and getting the orders for it. Payment links are also among the kinds of merchant dashboard data that the listing says Claude can access.